**Limiting the spend of every scheduled Managed Agents run**

To cap each session that a schedule launches in the Claude Managed Agents beta, set the limit once on the deployment, and every fired session receives a copy. A value of `"2500"` means $25.00, because amounts are cents. Forgetting the limit at first is recoverable, since a deployment without one can gain it later, and a cleared one can be restored. Individual sessions lack that flexibility, as their cap is create-only. The field in both places is `budget`.

```json
{ "budget": { "type": "limit", "max_list_cost": { "amount": "2500", "currency": "USD" } } }
```